Oluwaseun's repository has a frontend and a backend with separate dependencies. His Claude Code cloud setup script installs one, then the other, inside a retry loop that sleeps for a long time after each failure. New sessions time out during setup.

The setup script has a budget of roughly five minutes for building the environment cache, and two changes bring it back under that. Independent installs should run in parallel, each launched with `&`, followed by a final `wait`:

```bash
./install-frontend.sh &
./install-backend.sh &
wait
```

The two `.sh` files are his own install scripts, and neither depends on the other. He also removes the long retry sleeps, because a stalled retry loop counts against the same budget. His goal is a script that reliably finishes in under five minutes.